**The user profile step of EFS onboarding and its two variations**

The user profile step normally creates a profile for a new end customer and marks it as eligible for Enterprise Frontier Safeguards (EFS, beta). On Claude Models on Google Cloud (Google managed), it changes in two cases:

| End customer | Change |
| --- | --- |
| Has a user profile already | The existing profile is marked as eligible, and none is created. |
| Buys API access from the platform | The profile is created with `access_type` set to `passthrough`. |

In Java and PHP the field is spelled `accessType`, and in C# and Go it is `AccessType`.